**Design note: the fixed structure of a Claude Code agent team**

An agent team in Claude Code consists of a lead session and its teammates, each working in its own context window. The feature is experimental, and its current limitations define a shape that any plan has to fit.

The team belongs to one session. A session has exactly one team, scoped to that session, so there is no way to create additional named teams or to share a team across sessions.

Leadership does not move. The main session is the lead for its lifetime. A teammate can't be promoted to lead, and leadership can't be transferred.

The hierarchy has one level of teammates. Teammates cannot spawn teammates of their own, and only the lead can manage the team. A design with a "backend sub-lead" that recruits its own group of teammates won't work, so each piece of that work has to be assigned from the lead.

Teammates can still use subagents, the helper agents that return a result to their caller, with one restriction in in-process mode. An in-process teammate's subagents run in the foreground, because a teammate's background work can't outlive the lead's process. Claude Code returns an error when a teammate spawns a subagent whose definition sets `background: true`. A teammate's `run_in_background: true` request fails as well, either with an error or by running silently in the foreground. Subagents launched from the main conversation are treated differently and follow the background default.